# How to upload a custom skill for Claude Managed Agents with Python

A custom skill is expertise that you author as files and upload so that an agent in Claude Managed Agents (beta, header `managed-agents-2026-04-01`) can use it. These steps use the Anthropic Python SDK and the Skills API. Agents on Amazon Bedrock get skills from folders instead and do not use this API.

**1. Build the directory.** Put a `SKILL.md` file in a directory, together with any supporting files the skill needs. The example below calls the directory `example_skill`.

**2. Upload it.** A workspace accepts the skill as a zip archive or as individual files. The bundle goes straight to the Skills API; the Files API plays no part. In Python, the `files_from_dir` helper from `anthropic.lib` supplies the `files` argument:

```python
import anthropic
from anthropic.lib import files_from_dir

client = anthropic.Anthropic()

skill = client.skills.create(
    files=files_from_dir("example_skill"),
)

print(f"Created skill: {skill.id}")
print(f"Latest version: {skill.latest_version_id}")
```

**3. Check the display name.** This call leaves out the optional `display_name` field, so the skill is displayed under the `name` given in `SKILL.md`. To choose another label, set `display_name` to a value of at most 255 characters. Other skills in the workspace may share the same one. The field is `displayName` in Java and PHP and `DisplayName` in C# and Go.

**4. Keep the ID.** The value in `skill.id` has the form `skill_*`, and it is what you reference when attaching the skill to an agent. The response also reports `skill.latest_version_id`.